**Is there a third browser option in Claude?**

*I thought Claude had exactly two ways to browse, its own desktop browser and the Chrome extension. A friend mentioned a "cloud" one. Is that real?*

It's real, though not everyone has it. On Pro, Max, and Ultra plans, you may also have a cloud browser, which is in beta. Being on one of those plans doesn't guarantee that you'll see it.

The cloud browser comes in addition to the two options you know: the built-in browser in Claude Desktop and Claude in Chrome, the extension for your own Chrome browser. The support article [Use the cloud browser in Claude](https://support.claude.com/en/articles/18442783) explains how it works.